`pia-generation` is a skill in the privacy-legal plugin of Anthropic's GitHub repository anthropics/claude-for-legal. It produces a Privacy Impact Assessment (PIA) for a new feature, product or processing activity. The document follows the team's house format, using the structure learned from the team's seed PIA. The seed PIA is an existing assessment the team is happy with, which the plugin reads during its cold-start interview on first run. Like every output of the plugin, the result is a draft for attorney review.